One row per measurement, with metadata copied onto each row, is how nested ASM JSON turns into a flat CSV table. An analyst name, a measurement time or an instrument serial number that appears once in the hierarchy shows up again on every line that holds a measurement beneath it. This rule is the stated core principle of the flattening guide in the instrument-data-to-allotrope skill, which is distributed in the Bio-Research plugin of Anthropic's knowledge-work-plugins repository.